**Sending a secret somewhere other than `Authorization`**

Some services expect a key outside the `Authorization` header. On a self-hosted Claude Managed Agents server, whether an environment variable credential can supply it depends on the location. The egress gateway, which swaps the sandbox's placeholder for the real secret, does not substitute in URLs or request bodies. A different header works once you allow it, since the default covers `Authorization` alone. Name the extra headers together with `Authorization` in `CMA_EGRESS__SWAP_HEADER_NAMES` in `.env` if you run the Compose stack, or otherwise in the `egress.swap_header_names` setting.